Six field names are marked as required in one Claude Cookbook summarization tool, but only five have a type and description. The `properties` map of the Python tool definition covers `author`, `topics`, `summary`, `coherence` and `persuasion`, while the `required` list reads:

```python
["author", "topics", "summary", "coherence", "persuasion", "counterpoint"]
```

The sample output from `claude-haiku-5-5` contained the sixth field anyway, as a string of objections to the article's argument. The tool is `print_summary` from the April 2024 recipe on JSON extraction with tool use, and the undefined field is `counterpoint`.